General evaluation methods apply to multilingual Claude applications one language at a time. A developer defines success criteria, which state what good output looks like, then builds evaluations that measure output quality in each language the application supports. An app offering Arabic, German and Yoruba would be measured in all three. This matters because performance varies by language, and Claude is capable in many languages beyond those with published benchmark scores.